**Should Claude see real rows, or only the schema?**

*First time building a question-to-SQL tool. I paste in table and column names. Would showing some actual data help, and how would I format it?*

It can help. The Claude Cookbook guide "Text to SQL with Claude" (September 23, 2024) says that giving Claude more information about data structure and content, in addition to the database schema, can lead to better queries. One of its suggestions is data samples: include a few rows of actual data for each relevant table in the prompt. Its example wraps them in `<data_sample>` tags, with a header row of column names and values separated by pipes:

```
<data_sample>
Sample data for employees table:
id | name | age | department_id | salary | hire_date
1 | John Doe | 35 | 2 | 75000.0 | 2020-01-15
2 | Jane Smith | 28 | 3 | 65000.0 | 2021-03-01
</data_sample>
```